**Q: I'm tired of pasting CI failures into Claude Code by hand. Can a failed build notify the session I'm debugging in?**

It can, through a channel acting as a webhook receiver. A Claude Code channel is an MCP server that pushes events into your running local session. A webhook from CI, your error tracker, a deploy pipeline, or another external service arrives where Claude already has your files open and remembers what you were debugging.

Events only arrive while the session is open, so run Claude in a background process or persistent terminal for always-on use. Channels are a research preview. The included ones are Telegram, Discord, and iMessage, and you can build your own for systems that don't have plugins yet.